Silence from the client's log in the first seconds calls for a retry, not a diagnosis. On a Helm install of a Claude Enterprise MCP tunnel named `mcp-tunnel`, the search to rerun is:

```bash
kubectl -n mcp-tunnel logs -l app.kubernetes.io/component=gateway -c tunnel-client --prefix --tail=-1 |
  grep -E "relay authenticated|at capacity"
```

Should the repeated search also lack a `relay authenticated` line, which marks Anthropic's acceptance of the connect token, move on to the case called "The tunnel client never connects". This advice covers research preview tunnels only from release 3.0.0.